The operations lead at a board-game rules chatbot company is writing a runbook. The Google Cloud half is finished: a labeled KMS key exists and Anthropic's service account has access. She needs the Claude half in the right order, with the point of no return marked.

For customer-managed encryption keys (CMEK) on Claude Platform, an Organization Admin works through three stages in the Claude Console:

1. **Add** the key by giving a display name, choosing **Google Cloud KMS** if asked for a provider, and pasting the key's full resource name.
2. **Verify** it, looking for **Connected**.
3. **Attach** it to a workspace.

The third stage is the irreversible one, because an attached key can't be removed or replaced. If she prefers a script over clicks, the Admin API can handle this part of the setup on Claude Platform in place of the Console.